Ingrid leads a mobile team that keeps its plugin configuration in a shared folder beside each app repository. She starts Claude Code with that folder added:

```bash
claude --add-dir ../shared-tools
```

On a new laptop, the folder's extra plugin marketplaces and enabled plugins don't show up.

The missing step is trust. Claude Code 2.1.319 (November 6, 2026) changed directories added with `--add-dir` so that they contribute `extraKnownMarketplaces` only once that directory's own trust dialog has been accepted. In interactive sessions the same condition applies to `enabledPlugins`.

Trusting the app repository isn't what counts here, because the dialog has to be the added directory's own. After Ingrid accepts the trust dialog for `shared-tools`, the folder can contribute both settings to her interactive sessions.